**Acceptance checklist: signing off an MCP tunnel on Kubernetes**

Use this list before declaring a Helm deployment of an MCP tunnel on Claude Platform finished. The tunnel lets Anthropic's side reach *upstream* MCP servers, meaning the servers that run within reach of your cluster and are listed under `gateway.config.routes`.

1. **Access is granted.** The feature is a research preview, and you request access at https://claude.com/form/mcp-tunnels before trying it. Claude Enterprise has separate MCP tunnel guidance.

2. **The cluster can dial out.** It needs outbound connectivity to `api.anthropic.com` on 443 TCP and to the tunnel edge on 7844 TCP and UDP.

3. **The chart is installed.** Anthropic's Helm chart deploys the tunnel stack as one Deployment and attaches it to your tunnel.

4. **A consumer uses the server.** Installation is not the last step. Next you attach a tunneled upstream server to whatever will use it. Two consumers are supported, a Managed Agent and the Messages API, and either one can serve as your end-to-end check. Give it an address of this shape:

   ```
   https://<route>.<your-tunnel-domain>/<path>
   ```

   Here `<route>` is a key from `gateway.config.routes`, and `<path>` is whatever the upstream server serves at.

5. **A failed check has been investigated.** Read the logs of both containers first:

   ```bash
   kubectl -n mcp-tunnel logs deploy/mcp-tunnel -c mcp-proxy
   kubectl -n mcp-tunnel logs deploy/mcp-tunnel -c cloudflared
   ```

   Then turn to Anthropic's troubleshooting guidance for MCP tunnels, which diagnoses connectivity, TLS and routing issues.